A data analyst at a grocery delivery service has written guidance on item substitutions for the company's agent. It looked good in a few trial chats, and she asks whether that is enough to send it for review.

Under the `CONTRIBUTING-skills.md` template in Anthropic's single-agent-loop-kit, it is not. Her guidance is a skill, which the agent loads on demand, and the checklist includes three conditions about evals, the scored tests of the agent:

- The skill ships with its own eval, in the same folder or linked from it.
- It was tested with and without the skill, and the score is better with it.
- The shared end-to-end eval was run and did not get worse.

The comparison shows whether her skill helps, and the shared eval checks the whole agent. All three must be true before review.